**Which header GitHub access needs**

Mounting a GitHub repository in an agent session relies on Claude Managed Agents, which is a beta offering on the Claude API, Claude Platform on AWS, and Claude Models on Google Cloud (Anthropic managed). Features at this stage are reached with a beta header ahead of joining the standard API. For GitHub access, the required value is `managed-agents-2026-04-01`.